**Review Notes: Correcting a Roadmap Draft About MCP Interceptors**

A colleague's roadmap draft made four claims about interceptors in the Model Context Protocol (MCP). Interceptors are a proposed primitive for validating and transforming context operations. Each claim is checked here against the initial charter of the Interceptors Working Group, whose changelog dates it 2026-04-21.

**Draft: "The interceptor specification has been accepted."**
Acceptance is a goal. The charter's success criteria call for an accepted SEP covering validators (pass/fail inspection) and mutators (payload transformation), hooks for lifecycle events, and chain execution that is aware of trust boundaries. SEP-1763: Interceptors was listed as Draft. The line should say so.

**Draft: "One reference SDK is enough for the group to finish."**
The threshold is at least two Tier-1 SDKs. Go and C# are the two named, and each reference implementation carried the status In Progress.

**Draft: "Every MCP server will need code changes to use interceptors."**
This contradicts one of the group's aims. A common sidecar runtime is planned precisely so that platform teams can roll out interceptors without editing individual MCP servers. The draft should add that the runtime was only at Ideating.

**Draft: "Testing tools are not part of the plan."**
They are. CLI tooling to invoke and test interceptors appears among the success criteria, and the matching work item, a CLI client, was listed as Ideating.

The revised roadmap should attach the date 2026-04-21 to every status above, because the statuses describe the work as the initial charter recorded it.